**Logging back in to a tool that Claude Code was connected to**

Marisa, a site reliability engineer, uses Claude Code to read errors from her team's monitoring service. One morning the connection asks for authentication, and she assumes she has to delete it and set it up from scratch.

The monitoring service is connected as a remote MCP server. MCP, the Model Context Protocol, is the open standard through which Claude Code reaches external tools, and this server protects access with an OAuth login. Claude Code lets Marisa repeat that login from inside her session. At the Claude Code prompt she opens her list of servers:

```text
/mcp
```

She then selects the server in the list and signs in from that server's menu. These three steps (run `/mcp`, pick the server, sign in from its menu) are how a user signs in again to an OAuth server in Claude Code.